`headers_wo`, the request-header map on the Anthropic Terraform provider's `anthropic_telemetry_destination` resource, rejects reserved header names. Examples include `host`, `cookie` and `user-agent`, along with names that start with `content-`, `proxy-`, `x-forwarded-` or `anthropic-`. For this check, an underscore (`_`) in a name counts as a hyphen (`-`), so `user_agent` is treated as `user-agent`.